A car-rental company has started offering electric vans, and its Claude booking assistant has to explain charging. The developer's habit is to clone the assistant's setup under a fresh ID and repoint every service at the copy.

Claude Managed Agents (beta) makes the clone unnecessary. The assistant is an agent, a persisted and versioned config, and its behavior is changed by updating it:

```
POST /v1/agents/{id}
```

An update that changes the agent bumps its version under the same ID, so services that reference it by ID string get the charging instructions in their new sessions.

One exception depends on how the agent is managed. If it is defined in a version-controlled file and synced with the `ant` CLI's `ant apply`, the developer edits that file and re-runs `ant apply` instead. Updating it outside the files makes the next `ant apply` refuse to run.